**My agent's prompt says the code lives in `/workspace/repo`, but our GitHub repository is named `billing`. Will those line up in a Claude Managed Agents session?**

Only if you set `mount_path`. It's optional, and leaving it out mounts the repository at `/workspace/<repo-name>`, which for you is `/workspace/billing`. Add it to the `github_repository` entry in the `resources` array of CreateSession:

```json
"resources": [
  {
    "type": "github_repository",
    "url": "https://github.com/owner/billing",
    "authorization_token": "ghp_...",
    "mount_path": "/workspace/repo",
    "checkout": { "type": "branch", "name": "main" }
  }
]
```

Both `url` and `authorization_token` are required. The `checkout` object is optional: it takes a branch as shown or `{type: "commit", sha: "..."}`, and omitting it gives you the default branch. Managed Agents is a beta that uses the `managed-agents-2026-04-01` header.